**Q: TypeScript Agent SDK: how many times does a failed API call get retried, and can I change it?**

The default is `10` retries. Change it with the `CLAUDE_CODE_MAX_RETRIES` environment variable, passed through the `env` option of `query()`. The value is capped at `15`, unless `CLAUDE_CODE_RETRY_WATCHDOG` is set on Claude Code v2.1.199 or later, in which case the cap doesn't apply.

```typescript
import { query } from "@anthropic-ai/claude-agent-sdk";

const result = query({
  prompt: "Analyze this code",
  options: {
    env: { ...process.env, CLAUDE_CODE_MAX_RETRIES: "2", API_TIMEOUT_MS: "120000" },
  },
});
```

Retries don't share one clock. Each retry gets its own `API_TIMEOUT_MS` window, which is the time an attempt can wait for response headers. In the example, every retry may wait up to 120,000 milliseconds for its headers.